**Schema compilation in structured outputs**

Structured outputs on the Claude API, which enforces a response format from a schema, compiles that schema before using it. A new or changed schema pays a one-time wait for compilation. The compiled result is cached, but only for a while after its last use. To avoid paying the wait repeatedly, keep schemas and the tool set stable, and do not generate a schema per request.